**Q: New to Claude Managed Agents. I assumed every helper agent has to be created through the API first. Is that right?**

It isn't. Managed Agents (beta) also has inline agents, which are never saved. The agent that the session runs can define one at the point where it delegates a task. A dynamic workflow, meaning a program the agent writes to run many agents in the background, can define them too, and it writes a system prompt for every inline agent it defines.

An inline agent takes its model, tools, MCP servers and skills from the agent that the session runs. When a helper needs a different model or toolset, create it ahead of time and list it as a predefined agent. Inline agents are part of the `multiagent_20261001` type, which isn't available on Amazon Bedrock.